The Shopify Sales & CRO Skills - Automations.app plugin in the Claude marketplace drafts abandoned-cart and win-back automations for Shopify stores, and it plans A/B tests that measure both sales and profit. Its listing includes a disclosure about what the output can contain: "Results may recommend a free signup for Poptin's own service or mention its paid plans."